**Q: If Zoom itself goes down, my understanding is that the Zoom plugin's high-volume design holds on to pending meeting creations in a queue. Have I got that right?**

You have. The High-Volume Meeting Platform use case names a downstream Zoom outage as one of its failure cases, and its fallback has two effects. A circuit breaker, a mechanism that halts calls to a failing service, opens. Meanwhile, the meeting-create commands stay queued. One stated reason for choosing the pattern is needing a degraded-but-safe mode during Zoom or network instability. The design is part of the Zoom plugin, a partner-built Claude plugin in Anthropic's knowledge-work-plugins GitHub repository.